A `thinking` block in a Claude Messages API stream follows a set order of events. It opens with `content_block_start`, where both the `thinking` and `signature` fields are empty strings. Then come `thinking_delta` events with the block's text, a `signature_delta` event with the signature that the API uses to verify the block's integrity, and `content_block_stop`.

```sse
event: content_block_start
data: {"type": "content_block_start", "index": 0, "content_block": {"type": "thinking", "thinking": "", "signature": ""}}
```